**I'm an admin reviewing Chat in Claude Desktop on 3P. How much of a user's disk can Claude actually touch in a chat?**

Very little. In a Chat conversation in Claude Desktop on third-party (3P), Claude can't read or write the filesystem beyond these places:

- the conversation's own uploads and scratch directories
- its own transcript and saved tool results, read-only
- the memory that the conversation uses
- live artifacts (interactive pages), designs, and slide decks, which Claude can change only with its artifact tools

Two kinds of reading sit outside that list: folders added to the conversation's project, and, in Claude Desktop 19.56994.0 or later, the user's earlier chats and tasks. Some Chat restrictions don't apply to a plugin that the conversation loads, since its hooks and mods run on the device as the user.